**Does your provider limit prompt-free operation in Claude Code?**

Whether you reach Claude through Microsoft Foundry, Amazon Bedrock, Google Cloud's Agent Platform, Claude Platform on AWS, the Anthropic API, or a signed-in Claude apps gateway session, the provider doesn't exclude you from Claude Code's classifier-screened permission mode, known as auto mode. All users can use it. Should it be reported as unavailable, look through the mode's full requirements, which include the list of supported models and, for Team and Enterprise plans, a control at the organization level.